**Q: Planning runs on an Opus model, then Claude Sonnet 5.6 takes over the same conversation to execute. Does it matter which Opus does the planning?**

It matters for the reasoning. When a conversation moves to Claude Sonnet 5.6, earlier thinking carries over only if one of these produced it:

- Claude Opus 5.5 or earlier
- Claude Sonnet 5.5 or earlier
- Claude Haiku 5.5 or earlier

A plan reasoned out by Claude Opus 5.5 therefore keeps its thinking through the handoff. Claude Opus 5.6 isn't on that list, so its reasoning doesn't carry over to Claude Sonnet 5.6. Send the full history in either case. The API drops any thinking blocks that Claude Sonnet 5.6 can't read and doesn't bill for them.